Thinking tokens draw on the same context window as the rest of a Claude API conversation, a window of 1M or 200k tokens depending on the model. They can therefore consume the last of the available space. If the limit cuts off Claude's output while the thinking block is still being generated, the turn is truncated at that point and includes no text response.